**Reusing a tuned style checker in a big editing job**

A magazine's developer spent weeks refining an agent that checks house style. She now wants a large archive edit in which many agents share the work, and she wants her checker available there alongside whatever helpers the job needs.

In Claude Managed Agents (beta), a workflow is a program that an agent writes to run many agents. An agent in a workflow run is one of two kinds. An inline agent is defined by the workflow program itself. A predefined agent is one that you list in the `predefined_agents` list of `workflows`, the setting in the agent's `multiagent` block. Her style checker belongs in that list, and the program can define the other helpers inline. The list is `predefinedAgents` in the Java and PHP SDKs. In C# and Go it is `PredefinedAgents`, within `Workflows`.